**Streaming and its neighbors on Claude Platform**

Setting `"stream": true` on a Messages API request makes the response arrive in pieces as server-sent events, in which each event carries a type and a JSON payload. No Claude model is excluded. The platforms that offer it are Microsoft Foundry, Claude Models on Google Cloud (Google managed or Anthropic managed), Claude Platform on AWS, Amazon Bedrock, Bedrock's `bedrock-runtime` endpoint, and the Claude API itself. The `bedrock-runtime` endpoint carries a qualification: it supports streaming across all models, but it does not stream plain server-sent events.

Different content travels in different deltas, the increments that build up a content block. Text arrives like this:

```sse
event: content_block_delta
data: {"type":"content_block_delta","index":0,"delta":{"type":"text_delta","text":"I'll check"}}
```

Thinking has two event types of its own, `thinking_delta` and `signature_delta`. Tool input comes as fragments of JSON, as in this piece of a web search call from `claude-opus-5-6`:

```sse
event: content_block_delta
data: {"type":"content_block_delta","index":1,"delta":{"type":"input_json_delta","partial_json":"{\"query"}}
```

Developers who want tool input sooner can use fine-grained tool streaming. It skips buffering on the server, and the result is lower latency for the tool input JSON.

Some workloads gain nothing from incremental delivery. When an application has many requests to run and no need for real-time replies, batch processing is the fitting feature, because it handles large volumes asynchronously.